**Team policy: handling schema mismatches in tool runner code**

These rules apply to services that use the Claude SDK tool runner (beta) in Python, TypeScript or PHP. A *failed turn* means a response that doesn't match your schema. It is rare, and models later than Claude 5.5 can mark it with the stop reason `schema_enforcement_failed`.

**Rule 1: Detect it at the end.** The runner leaves its loop on that stop reason unless your code changes the messages during the turn, so read the stop reason of the final message. Services with a JSON output format must also be ready for a parse error, which the runner can raise instead.

**Rule 2: Retry from a fresh runner.** Start a new one whose messages exclude the failed turn.

**Rule 3: Stay on the latest SDK.** The runner is meant to skip a failed turn's tool calls, but versions released before August 26, 2026 can execute them, including a call that was never finished.

**Rule 4: Never re-add the failed turn.** In TypeScript and PHP, placing it last in the history through `pushMessages()` or `setMessagesParams()` causes the runner to execute its calls.

**Rule 5: Check before executing.** Any code that runs a tool call itself first confirms that the stop reason is `tool_use`. The same check precedes `generate_tool_call_response()` in Python and `generateToolResponse()` in TypeScript, since both run the calls of a failed turn.

**Rule 6: Restrict eager execution.** Python's `run_tools_eagerly` and TypeScript's `runToolsEagerly` let a complete call run before the turn stops, so they stay off for tools with side effects.

Rules 3 through 6 correspond to the four exceptions under which a failed turn's calls can still run.